**Why hold back the newest Claude Code data?**

*I'm curious about the design. When I query today's date in the Claude Code Analytics API, the latest commits from my team aren't counted. Is the cutoff deliberate, or just slow processing?*

The cutoff is deliberate. The Claude Code Analytics API includes only data older than 1 hour in its responses, and the purpose is to keep paginated results consistent. Pagination is cursor-based: while `has_more` is `true`, you send the `next_page` value as the `page` parameter, and each pagination session keeps a consistent data boundary so records are neither missed nor duplicated. The practical effect is that the most recent hour of Claude Code activity is absent from any query, so treat figures for the current UTC day as incomplete.